**Q: Minimum Python for `anthropic` 1.x? And can I fold that bump into the same commit as the code fixes?**

Python 3.10 or later is required by the `anthropic` Python SDK 1.x.

Keep the bump separate. Most of the 0.x to 1.x upgrade is mechanical editing, such as renamed types and `httpx` imports that become `httpx2`, and a type checker flags nearly all of it. Raising the project's Python floor and trimming the CI matrix (the set of Python versions your pipeline tests) is different: it decides which interpreters the project supports, so the project's owners should make that call. Propose the floor of 3.10 and the matching CI matrix as their own change, so they can be reviewed and approved apart from the call-site edits.